**How long does a Claude Managed Agents transcript stick around, and does Zero Data Retention change that?**

A transcript stays until you delete it. Sessions in Claude Managed Agents (beta) are stateful resources, so their transcripts persist after the agent stops working, and removing them is an action you take yourself.

As for Zero Data Retention (ZDR), the Managed Agents session event stream is not eligible for it. One exception exists: self-hosted Managed Agents under Legacy ZDR. Outside that case, ZDR doesn't apply to the session event stream.